Maeve is on call at a hotel booking company whose existing integration manages MCP tunnels through the Claude Admin API. She has to retire one tunnel by hand from a terminal and is unsure what JSON to send.

No payload is needed. The beta Archive Tunnel call is a POST with an empty body, and the tunnel's ID goes in the path:

```bash
curl https://api.anthropic.com/v1/organizations/tunnels/$TUNNEL_ID/archive \
    -X POST \
    -H 'Content-Length: 0' \
    -H 'anthropic-version: 2026-10-21' \
    -H 'anthropic-beta: mcp-tunnels-2026-05-19' \
    -H "Authorization: Bearer $ANTHROPIC_API_KEY"
```

A 200 response returns the tunnel object with `archived_at` filled in. Maeve should check `$TUNNEL_ID` first, because archival is irreversible. The endpoint is deprecated: it works for existing integrations with this beta header and the `org:manage_tunnels` scope during the migration window, after which it will be removed. `/v1/tunnels` on the Claude API supersedes it.